All the comments in a moderation batch travel to Claude together, as the text of one user turn. They are not given a turn each or a request each. Anthropic's Python example writes them into a prompt string called `assessment_prompt` and sends that string in the `messages` parameter of a single Claude API call to `client.messages.create`:

```python
messages=[{"role": "user", "content": assessment_prompt}],
```

The function built this way, covering the whole batch at the prompt level, is `batch_moderate_messages`.